**Q: My MCP agent crashed, and I want to ask the server which event subscriptions I still have. Which method lists them?**

No such method exists. In SEP-3415, the MCP Events extension proposal (created 2026-10-05, status Final), the client owns all subscription state in each of the three delivery modes: poll (`events/poll`), push (`events/stream`) and webhook (`events/subscribe`). Your client is expected to keep its own subscription registry.

From that registry you can rebuild the server's side at any time. For webhooks, send `events/subscribe` again, which is safe because it is idempotent. For poll or push, resume using the cursors you stored. A cursor is the opaque, server-defined position that lets a client pick up where it left off after a disconnect.